**`url_policy` checks `navigate` and nothing else**

`url_policy` (TypeScript: `urlPolicy`) on Claude's beta browser toolset is consulted for `navigate` calls only. Requests that a loaded page makes never reach it. Neither do pages that open by some other route, such as a redirect or a link that Claude clicks. To control that traffic in the Python or TypeScript SDK, intercept requests in the driver, the code you supply to operate the browser.